The on-call runbook at a ferry company says that a failed publish leaves nothing behind, so the engineer may simply rerun it. For new Claude add-ons, that line needs rewriting.

In the Plugins API for Claude Enterprise organizations, a `5xx` from `POST /v1/organizations/plugins` does not show that the plugin is absent. The SDK can also send a failed upload again by itself, so more than one attempt might have been made. The runbook needs two branches:

- **`503` `registration_pending`:** the plugin was created, but its registration did not complete. Do not resend the create. Upload the same files as a version of the plugin named in `details.plugin_id`, using `POST /v1/organizations/plugins/{plugin_id}/versions`.
- **Any other `5xx`:** the plugin might have been created. Find out whether the upload was stored.

The create call uses an Enterprise Admin API key with the `write:plugins` scope.